**Q: I write a lot of IEPs. If I use MagicSchool's generator and slip up by typing a child's name into my notes, what happens?**

MagicSchool founder Adeel Khan addresses exactly this case in Anthropic's case study: "If you accidentally include the student's name, the AI removes it in the background." The tool in question is MagicSchool's Individual Education Plan (IEP) generator, which drafts comprehensive plans based on teacher observations while protecting student privacy. The case study offers it as an example of the value that MagicSchool's core audience of educators places on privacy, safety, and responsible AI use. MagicSchool is a K-12 AI copilot built with Claude.